The ad-manager skill in Anthropic's Small Business plugin states that ad platform numbers and CRM (customer relationship management) numbers will never match, and that "the gap is information, not an error." It lists three reasons the CRM reports fewer ad-driven results. The source field is blank on records created by hand, phone calls and walk-ins carry no digital source at all, and some form fills never became a CRM record.